**Auth for `GET /v1/sessions` on Google Cloud, Anthropic managed: API key or something else?**

Use a Google Cloud access token. A List Sessions request on Google Cloud (Anthropic managed) has an `Authorization: Bearer` header, but the value is a token printed by the `gcloud` command-line tool, in the place where a call to `api.anthropic.com` would put `$ANTHROPIC_API_KEY`:

```bash
-H "Authorization: Bearer $(gcloud auth application-default print-access-token)"
```

The `$(...)` syntax makes the shell run `gcloud auth application-default print-access-token` and insert its output into the header, which is why the header is wrapped in double quotes. List Sessions, which returns Managed Agents sessions, is in beta, and the request also sends `anthropic-version: 2026-10-21` and `anthropic-beta: managed-agents-2026-04-01`.